**`vite.config.ts` for an MCP App**

`vite.config.ts` tells Vite how to bundle the UI of an MCP App, an interactive Model Context Protocol application, into one HTML file. It imports `defineConfig` from `"vite"` and `viteSingleFile` from `"vite-plugin-singlefile"`. The exported configuration enables the plugin, names `mcp-app.html` as the input and writes output to `dist`.

```typescript
import { defineConfig } from "vite";
import { viteSingleFile } from "vite-plugin-singlefile";

export default defineConfig({
  plugins: [viteSingleFile()],
  build: {
    outDir: "dist",
    rollupOptions: {
      input: "mcp-app.html",
    },
  },
});
```